**Microsoft Foundry: how do I list a skill's versions?**

*I've got a Foundry resource name and a Foundry key. Where does the key go when I want the versions of a Claude skill?*

Put it in an `api-key` header. On Microsoft Foundry, the List Skill Versions request uses your resource name as the first part of the hostname and adds `/anthropic` ahead of the `/v1/skills/...` path:

```bash
curl https://$ANTHROPIC_FOUNDRY_RESOURCE.services.ai.azure.com/anthropic/v1/skills/$SKILL_ID/versions \
    -H 'anthropic-version: 2026-10-21' \
    -H "api-key: $ANTHROPIC_FOUNDRY_API_KEY"
```

Fill `ANTHROPIC_FOUNDRY_RESOURCE` with the resource name, `ANTHROPIC_FOUNDRY_API_KEY` with the key, and `SKILL_ID` with the skill's identifier. The header value is the key alone, with no `Bearer` prefix in front of it.